Ten tools in the Litera connector for Claude deal with budgets and related lookups. On the budget side are `budget_search`, `budget_get_summary`, `budget_get_details`, `budget_get_categories`, `budget_get_progress`, `budget_get_total_realised_value`, and `budget_get_warnings`. The other three are `client_search`, `matter_search`, and `get_nomenclatures`. Each full name adds the prefix `foundation_scoping__`, as in `foundation_scoping__budget_search`, because together they form the connector's Foundation Scoping tools, which need the matching Litera Foundation product.